A 1920x1080 display, which has a 16:9 aspect ratio, is the setting chosen for optimal coordinate accuracy in Anthropic's example of Claude operating a browser through Playwright. Anyone looking for more options, or for details on how coordinates are scaled, is directed to the `.env.example` file. The project configured this way is the Browser Automation Demo with Claude, in the `browser-use-demo` directory of `claude-quickstarts`.